**So Claude's script handed me several tool calls in one paused response. I was going to answer them one request at a time. Is that right?**

Answer them together. In programmatic tool calling on the Claude API, Claude's code calls your tools from a code execution container, and a paused response can leave more than one call pending. Run the tools, then build a single user message containing one `tool_result` block for each pending programmatic call, each carrying the matching `tool_use_id`. Send it with the full history, the container ID and your original `tools` array. If the code pauses again on the next response, do the same thing for the new set of pending calls.